A review supervisor has limited staff time and worries that a thinly documented therapy request could look just as certain as a clear one. The Intake & Assessment subskill of Anthropic's Prior Authorization Review skill addresses this by asking Claude for honest confidence: low confidence should trigger warnings or human review, and borderline cases should be flagged for human review. For clinical extraction there is a concrete threshold. If overall confidence is below 60%, Claude displays "LOW CONFIDENCE WARNING - Extraction Confidence: [X]%", lists the low confidence areas, and offers three options: continue, request additional documentation, or abort. Flagging does not exempt other cases, since all of the skill's recommendations are drafts that need review and confirmation by appropriate professionals.